The `tres-data-collection-commit` skill in the TRES Finance plugin for Claude Code defines how Claude handles a failed attempt to start a commit, the Tres Finance job that collects on-chain wallet data. When the `triggerCommit` mutation returns `status == false`, Claude is to treat the result as a failure and show the returned `message` verbatim. It then offers three next steps: re-run the commit, check the wallet configuration, or contact support if the error is opaque.